**Disconnecting a GitHub organization from Claude so that it stays disconnected**

A GitHub organization that has been unlinked from a Claude Team or Enterprise organization can be linked again, because the Claude GitHub App remains installed on it. Preventing that takes one more action: uninstalling the app on GitHub, or limiting which accounts can be linked. The unlinking itself requires an Owner role, and it is done on the Git providers page by opening the organization's row menu and choosing **Unlink from this workspace**.